**After a rename, check both sides of the ski-report tool**

During a cleanup, a ski resort's developer relabels the tool that reports lift status, changing its name in the Go code only. The Claude Managed Agents agent that answers guest questions still lists it under the old label.

That mismatch needs fixing. The Go SDK's session tool runner, which executes allowed custom tool calls for a session, takes values of type `anthropic.BetaTool`. Each one is built with `toolrunner.NewBetaToolFromJSONSchema` and must be named exactly as the tool is named on the agent, where `Tools` are defined.

```go
runner := client.Beta.Sessions.Events.NewToolRunner(runCtx, session.ID, anthropic.SessionToolRunnerOptions{
    Tools: []anthropic.BetaTool{liftStatus}, // from toolrunner.NewBetaToolFromJSONSchema
})
```

The Go variable `liftStatus` can be called anything; the tool's name is what must agree. `runCtx` is the context shared with the app's event loop. Keep the SDK at its latest release, since older runners can run denied calls.